**My driver talks to the browser over a DevTools port on `127.0.0.1`. Our cloud firewall denies nearly everything, so web pages can't touch that port, right?**

They can. A cloud firewall, like a Kubernetes NetworkPolicy, is enforced outside the browser's container and doesn't see loopback traffic (`localhost`, `127.0.0.1`) inside it. If such external rules are all you have, a page that Claude opens through the browser toolset (Anthropic Python and TypeScript SDKs, beta) can reach anything listening on loopback in that container. A DevTools port is a serious case, because it shows a list of the browser's open tabs along with the address that controls each one. Don't count the cloud firewall as protection for that port or for any other loopback listener.